An application that rewrites an earlier message in a conversation and then resends the history can get a 400 error from Claude Opus 5.6. The condition that matters is whether the Messages API request passes the model's `thinking` blocks back. If it does, the earlier turns in `messages` have to stay as they were. Before moving to `claude-opus-5-6`, check whether the code edits earlier turns.